**One choice with display names in the SEP-1330 meta-schema**

A single selection among values such as hex colors is easier to present when each value has a readable name. The meta-schema proposed for the Model Context Protocol (MCP) on this point accepts a schema like this:

```json
{
  "type": "string",
  "anyOf": [
    { "const": "#FF0000", "title": "Red" },
    { "const": "#00FF00", "title": "Green" }
  ]
}
```

It must have `type` equal to `"string"` plus `anyOf`, may add a string `title` and `description`, and can contain nothing more. SEP-1330 (created 2025-08-11) names this definition `TitledSingleSelectEnumSchema`. The SEP's own titled single-select example uses `oneOf` instead, and the current specification settles actual requirements.